**Q: I'm auditing which Claude models our TypeScript Bedrock code refers to. Which releases of Anthropic's Bedrock SDK added, deprecated or dropped models?**

Three releases of `@anthropic-ai/bedrock-sdk` are worth noting for that audit:

- Version 0.34.0 (2026-09-28) added the model `claude-sonnet-5-5`.
- Version 0.30.0 (2026-06-05) marked Claude Opus 4.1 as deprecated.
- Version 0.24.0 (2025-08-05) removed older deprecated models.

Keep the last two separate. The removal in 0.24.0 happened ten months before Claude Opus 4.1 was marked as deprecated in 0.30.0, and what 0.30.0 reported for Claude Opus 4.1 was a deprecation marking. If you plan to use `claude-sonnet-5-5`, the release that introduced it to this SDK was 0.34.0.